Your product's refresh token for a person can stop working if that person later signs in with Claude through your connector and the new sign-in asks for a refresh token again. To avoid this in the beta for signing in with Claude, obtain refresh tokens only when people sign in from your product. In the connector flow, the sign-in request that your authorization server sends to `auth.claude.com` should have a `scope` that omits the value responsible, `offline_access`.